Reading the logs of his library-holds connector, Jun finds cancellations that arrived instantly and requests that never got a reply. Patrons say they saw no question.

His remote Model Context Protocol (MCP) server uses elicitation, the form and link requests that a server sends to the person using Claude during a tool call. On specification version 2026-07-28, Claude can't always show a request, and the server then sees one of these:

- No `elicitation` capability on the call
- `cancel` or `decline` at once
- `cancel` when the tool call times out
- No second call

Claude can also cancel a request without showing it when earlier requests went unanswered while Claude answered the same message from the person. Jun's code should handle each outcome without assuming that a patron saw the question and turned it down.